The operations planner for a regional courier company has a fleet of vans, dozens of stops each morning, and a Python codebase. He wants help working out which van should go where, and in what order.

The NVIDIA Skills plugin, made by NVIDIA and listed in the Claude marketplace at claude.com/marketplace/plugins/nvidia-skills, begins with this kind of problem. NVIDIA describes the plugin as agent skills for accelerated-computing workflows, "starting with cuOpt vehicle-routing optimization (VRP, TSP, PDP) via the cuOpt Python API."

Two details matter for him. The routing work goes through cuOpt's Python API, which suits a team already writing Python. The listing also names three problem types, VRP, TSP and PDP, so he can check which of them describes his daily dispatch before installing. Vehicle routing is where the plugin starts; its stated scope is accelerated computing more broadly.